**PHP dev here. I removed an EFS bucket setting and the old bucket isn't in any retired list. Safe to assume nothing depends on it?**

No, the absence doesn't mean that. With Enterprise Frontier Safeguards (EFS, in beta) on Google Cloud, an old Cloud Storage bucket shows up among a project's retired buckets only after EFS has stopped using it for new data.

In the PHP SDK, look at `retiredBuckets` when you retrieve the project's data controls. Java uses the same spelling, C# and Go use `RetiredBuckets`, and the API field is `retired_buckets`. Leave the bucket working with the access you granted, because Anthropic needs it for data already stored, and keep it until the `expiresAt` time listed for it.